Parallel agent workflows, in which independent tasks run across multiple agents simultaneously, enable separation of concerns, according to Anthropic. Different engineers can own and optimize individual agents independently without their work interfering with each other. Anthropic also says that, for complex tasks, handling each consideration with a separate AI call often outperforms trying to juggle everything in one call.